**Q: The browser says "Claude Desktop Import would like to connect to your Claude chat account." If I click Authorize, am I handing the app permanent access to my claude.ai account?**

No. That prompt appears when you use **Sign in to claude.ai…** in the import wizard of Claude Desktop on third-party (3P), and it grants a single permission: a one-time export of your own data. The export doesn't include content from other members of your workspace.

The import itself is also a one-time copy, so conversations you have on claude.ai afterward don't show up in Claude Desktop unless you import again. After you click **Authorize**, go back to Claude Desktop and click **Fetch export** to download the data.